Thomson Reuters is a global content and technology company that has spent more than 175 years building content and technology for professionals and institutions making consequential decisions. As Anthropic described it in July 2026, the company builds AI for legal, tax, accounting, compliance and other high-stakes professional workflows. Westlaw and Practical Law, used for legal research and practical guidance, are among its products, as is CoCounsel Legal, its professional-grade legal AI platform.